The hookify plugin's configure command starts by telling Claude to locate existing rules with the Glob tool, using this pattern:

```
pattern: ".claude/hookify.*.local.md"
```

Claude then reads each matching file and extracts two fields from its frontmatter, `name` and `enabled`. From those values it builds a list of rules with their current state, which it uses when asking the user which rules to toggle.